`data` and `next_page` are the two fields in the object returned by the Claude API's List Skill Versions endpoint, `GET /v1/skills/{skill_id}/versions`. The `data` field is an array of `SkillVersion` objects, which hold the listed versions. The `next_page` field is either a string token for fetching the following page of results or `null`.